A family-run stamping company tracks production in older software that isn't among the systems Claude links to directly. The controller assumes this rules the company out. It doesn't. Claude for Manufacturing, Anthropic's plugin, has four connectors (Autodesk Fusion, Infor, Microsoft 365 and Oracle NetSuite), but manufacturers can also use it with systems that have no connector. The method relies on files. The manufacturer saves regular exports from the unconnected system to Microsoft 365, which the plugin does connect to. Claude then works from those files to draft a quote or compile a production report. In this arrangement Claude reads the saved exports, so the controller's task is to get them into Microsoft 365 on a regular basis.